A teaching assistant for a programming course has just written his first Claude Code plugin. Students will ask what to type to run it, and he also wants to recognize his own entries when he opens the list of available commands.

Both answers come from the file name. According to the command-development reference in the plugin-dev plugin (anthropics/claude-plugins-official), a plugin's slash command is named after its Markdown file in the `commands/` directory. The file `plugin-name/commands/foo.md` produces the command `/foo`, and `bar.md` in the same folder produces `/bar`.

In `/help`, each of these carries a label naming the plugin it came from, in the form "(plugin:plugin-name)". The assistant therefore looks for entries such as `/foo (plugin:plugin-name)` and tells students to type `/foo`.